In Claude Code, typing `/claude-api cost-optimize` starts the cost-optimization command of the Claude API skill. The command builds a profile of where a workload's tokens go and then applies Claude Platform's cost levers in their order, with prompt caching as the first one.

```text
/claude-api cost-optimize
```

Its place is at the beginning of the process: run it before any search for further savings.